**`onFailure` on Claude Code command hooks**

`onFailure` is an optional field on a Claude Code command hook, the handler type that runs a shell command. It determines whether the action that triggered the hook goes ahead when the hook fails, and it takes one of two values, `"continue"` or `"block"`. The field requires Claude Code v2.1.295 or later.

```json
{
  "type": "command",
  "command": "/home/user/scripts/validate-mcp-write.py",
  "onFailure": "block"
}
```